# Design Note: Placing Claude Code Configuration in a Monorepo

Our developers start Claude Code in package folders such as `repo/packages/api`, so we need to know which files are found from there.

**Output styles can live at the top.** Claude Code discovers them from the current working directory and its parents, as well as from the user directory `~/.claude/` and managed settings. A style stored at the repository root is visible from the package.

**Hooks cannot rely on the root.** Hooks and the other `.claude/settings.json` keys load from the `.claude/` folder of the current working directory, with no parent-directory fallback. The user's `~/.claude/settings.json` and managed settings load alongside. A session started in `packages/api` does not pick up hooks from `repo/.claude/settings.json`.

**Local settings go the other way.** `.claude/settings.local.json` loads from the git repository root even for a session started in a subdirectory. The exception is where Claude Code doesn't use the repository root, such as on Windows.

**Rejected option: a shared settings folder passed with `--add-dir`.** From the `.claude/settings.json` and `.claude/settings.local.json` files of such a directory, Claude Code takes just two keys, `enabledPlugins` and `extraKnownMarketplaces`, and sometimes skips those too. Hooks placed there would not load.

**Workable options.** Personal configuration goes in `~/.claude/agents/`, `~/.claude/output-styles/`, or `~/.claude/settings.json`, where every project sees it. Team configuration ships as a plugin that teams install. Anyone who wants the root's hooks launches Claude Code from the root, the directory holding that `.claude/` folder.